To reconstruct what an agent did before automated safety monitoring flagged one of its messages, you list events rather than read a prompt and response. You need two things: the session's ID and a Developer API key allowed to view sessions in the workspace that the Safety Case concerns. List the events of the session, then those of every thread if there are threads. The ID is available in the Transcript file or from the message as the Safety Cases API returns it. This procedure applies to flagged messages from Claude Managed Agents under the Enterprise Frontier Safeguards beta.